**Q: I just became an organization owner in Claude for Government. Where do I set things up so they apply to all my people at once, rather than person by person?**

Use the organization-level Config page in the Claude for Government admin portal. That page is meant for organization owners, and it is where you set product settings and product behavior for everyone in your organization. It also shows how connectors and plugins inherited from your tenant behave. One limit to expect: a setting that carries the label **Locked by your tenant** is outside your control, and only a tenant administrator can change it.